**Is there a way to look up plasmids from Addgene while I'm working in Claude?**

Yes. The Claude marketplace lists an Addgene plugin whose stated purpose is to "Search Addgene's catalog of plasmids and viral preps." To use it, you connect your Addgene account, and the connection lets you search Addgene's catalog from Claude. The search covers two kinds of item, plasmids and viral preps. The plugin's page in the marketplace has an "Add to Claude" link. Connecting the account is the step that the listing names for using the search, so an Addgene account is part of the setup.

**I came across Addgene in the Claude marketplace and assumed it was a for-profit biotech company selling its own products. Have I got that right?**

No. According to its listing in the Claude marketplace, Addgene is a nonprofit, and it is a repository. The listing describes it as "a nonprofit repository for plasmids, viral vectors, and other materials developed by the global research community." By that description, the materials it holds were developed by researchers around the world, and the collection extends beyond plasmids to viral vectors and other materials. The Addgene plugin for Claude offers search over two categories in Addgene's catalog, plasmids and viral preps, once you connect your Addgene account.

**Addgene plugin for Claude: five tools total, correct?**

Correct. The Addgene plugin's page in the Claude marketplace lists these five tools:

```
get_genbank_url
get_plasmid
get_viral_prep
list_plasmids
list_viral_preps
```

Three of the names begin with `get_` and two begin with `list_`. Plasmids appear in two of them, `get_plasmid` and `list_plasmids`, and viral preps appear in another two, `get_viral_prep` and `list_viral_preps`. The remaining tool is `get_genbank_url`. Plasmids and viral preps are also the two kinds of item that the plugin lets you search for in the catalog of Addgene, a nonprofit repository of research materials, after you connect your Addgene account.